**The 500 MB limit is about storage, not prompts**

The Files API's 500 MB maximum sets how large a stored file can be. It says nothing about whether that file fits in a prompt. When a `/v1/messages` request references a `file_id` whose file is bigger than the context window, the Claude API rejects the request with a 400 error. A 500 MB plain text file is an example: it sits at the Files API's size limit, yet using it in a Messages request exceeds the context window size.